**Splitting work across several models and combining the results**

To analyze financial reports, one Claude Cookbook recipe assigns extraction to Haiku sub-agents and synthesis to Opus; it dates from March 2024 and is called "Using Haiku as a sub-agent". A related design has a central large language model hand tasks out dynamically to worker models and synthesize what they return. That design is the orchestrator-workers pattern, which the Cookbook described in a December 2024 recipe named "Orchestrator workers".